**The Text-to-SQL Cookbook and Its Evaluation Suite**

Text-to-SQL is the task of turning a question written in ordinary language into a database query. Anthropic's claude-cookbooks repository on GitHub covers it in "Text-to-SQL with Claude", under `capabilities/text_to_sql`. The cookbook teaches how to generate complex SQL queries from natural language with prompting techniques, self-improvement and RAG (retrieval-augmented generation). It has three parts: `guide.ipynb`, the main tutorial notebook; `data/`, which holds data files for examples and testing; and `evaluation/`, which holds evaluation scripts built on the evaluation tool Promptfoo.

The evaluation is organized around one file, `promptfooconfig.yaml`, which the evaluation README calls "the heart of our evaluation setup." The file defines four sections. Prompts are imported from `prompts.py` and are designed to test various aspects of language model performance. Providers is where the Claude model or models in use are configured. Tests holds the test cases, each specifying inputs and expected outputs. Output sets the format and location of the evaluation results.

Two of these sections can draw on options that Promptfoo provides. According to the README, Promptfoo offers various built-in test types, described in its documentation, and users can also define their own. It supports various output formats as well.

A reader who runs the suite should expect some failures. The authors state that they designed the evaluation to be moderately challenging, and that not every test will pass out of the box.